Web search on the Anthropic API has three admin settings that organizations can use for additional control, as Anthropic described them on May 7, 2025. Domain allow lists specify which domains Claude can search and retrieve information from, so results come only from approved sources. Domain block lists prevent Claude from accessing certain domains that may contain sensitive, competitive, or inappropriate content for the organization. Organization-level management lets administrators allow or prohibit web search use for the whole organization.